Owen champions Claude Code on an infrastructure team and keeps forgetting his recurring check-ins. The Champion Kit plugin's `/champion-kit:routines` command gives him ready-to-paste `/schedule` lines for five of them: a weekly patterns digest, a monthly stale guidance check, a weekly question digest, a quarterly maturity check and a monthly lead update draft. Scheduled tasks are in research preview.

These tasks run unattended in the cloud, so each line is written cautiously. It limits what it reports, makes no edits, and tells the session not to call connectors. When Owen pastes a line, the Champion Kit README advises him to keep that wording and to remove every connector he can.